`remoteUser` is the dev container setting for the account used inside the container, and it matters when Claude Code runs unattended. The Claude Code CLI refuses the `--dangerously-skip-permissions` flag if it is launched as root. Before relying on that flag in a dev container, confirm that `remoteUser` names a non-root account, for example `node`, whose home directory is `/home/node`. With root as the user, the flag is rejected, so the session cannot skip permission prompts this way.